Laser pointers and laser-equipped devices are banned at Code with Claude 2026, as are aerosol containers like air horns and spray paint, and any alcohol not purchased or served by the venue. Pepper spray, mace, Tasers and stun guns are barred, and so are illegal substances and drug-related items. The ban extends to fireworks, explosives, hazardous materials, firearms, projectile-launching devices and every kind of weapon, even a replica. All of these appear among the prohibited items in the Code with Claude Code of Conduct.